`"read_only"` is the `access` value that restricts writing to a memory store (public beta, persistent text documents) attached to a Claude Managed Agents session. Its enforcement depends on the environment. A cloud sandbox makes the mount itself read-only at the filesystem level. A self-hosted sandbox enforces it through the worker's `write` and `edit` tools and through the upload path, so `bash` remains able to alter the local copy.

```python
{"type": "memory_store", "memory_store_id": store.id, "access": "read_only"}
```

The entry above, in Python, belongs in the `resources` list at session creation.